**Q: A teammate mentioned a `system_warning` message about token usage in our Claude Haiku 4.5 tool loop. When does that show up, and whose job is it to send it?**

The Claude API sends it, after each tool call. It is part of context awareness, the automatic feature that lets a model track how much of its context window remains. An update looks like this:

```xml
<system_warning>Token usage: 35000/200000; 165000 remaining</system_warning>
```

Here 35,000 of 200,000 tokens are used and 165,000 are left. Your code has nothing to enable and does not send this tag. Only Claude Haiku 4.5 and Claude Sonnet 4.5 receive these updates, which let them manage long tasks against the space that remains. Claude Sonnet 4.5 is retired on Anthropic-operated platforms; partner-operated platforms follow their own retirement schedules.